"Claude isn't on in this channel yet" is the opening of a Slack notice from Claude Tag, which is Claude working in a team's Slack channels on Team and Enterprise plans. The notice means the **Launch Claude Tag** step of setup hasn't been finished. It differs from getting no reply at all, which means the channel isn't covered. For that second case, the admin opens `claude.ai/admin-settings/claude-tag` and checks that the workspace appears on the **Channels** tab under **Claude's access**.